An IT administrator at a law firm added a document storage connector to the configuration file and expected it to show as working. After setup, it appears with ⚪ instead of ✓. In the litigation-legal plugin of anthropics/claude-for-legal, the `cold-start-interview` skill does this on purpose when it probes integrations. Claude is told to report ✓ only if an MCP tool call actually succeeded. A connector that is configured but untested gets ⚪, along with a one-line how-to for confirming it. The skill says never to report ✓ from `.mcp.json` declarations alone, because that misleads users into thinking something is wired up when it isn't. The administrator can follow the how-to line, then run `/cold-start-interview --check-integrations` to refresh the table.